Message Batches API requests on Claude Platform can use most of what the Messages API offers, including vision, tools and caching. The exceptions are specific. A request inside a batch can't set `stream`, `speed` or `fallbacks`, and it can't set `max_tokens: 0`. Async tools are also excluded, which covers both the wait tool and the `status` field on a `tool_result`.